After a participant's camera goes off in her online auction site, Mei's cleanup code sometimes throws an error, because it assumes she always gets back one thing to remove from the page. In the Zoom Video SDK for Web, `await stream.detachVideo(userId)`, the call that stops rendering a user's video, can return a single element or an array of elements. The video-rendering guide in the Zoom plugin for Claude handles both shapes by testing the result first:

```javascript
const elements = await stream.detachVideo(userId);

if (Array.isArray(elements)) {
  elements.forEach(el => el.remove());
} else {
  elements.remove();
}
```

If `Array.isArray(elements)` is true, Mei calls `.remove()` on each entry. Otherwise she calls `.remove()` once on the lone element.